**Q: We already have a working codebase. If we adopt the Aqua plugin, I assume we still have to go through Discover, Deploy and Init like a brand-new project would?**

That assumption is mistaken. The Aqua plugin, listed in the Claude plugin marketplace, has a separate component for this case called `aqua-adapt`. It is stage 1 of AQUA (AI-powered Quality & Unified Application Engineering) for existing code, and it takes the place of the Discover, Deploy and Init stages. According to the listing, `aqua-adapt` surveys the code and brings a project that already exists into AQUA, "so work continues as if AQUA had built it." For your team, `aqua-adapt` is the first stage in place of those three.